A music school's lesson-scheduling tools run on Kubernetes, where an earlier attempt left a bad installation credential in the cluster. The developer now has a good one and needs to swap it in.

For a Claude Enterprise MCP tunnel on Helm, the setup token lives in the `tunnel-setup` Secret. If the old Secret holds the wrong credential, the developer first records which one. Then these commands delete the old Secret and create the new one, with the token pasted at the prompt:

```bash
kubectl -n mcp-tunnel delete secret tunnel-setup --ignore-not-found
(
  printf 'Setup token: '; read -rs TOKEN; echo
  [ -n "$TOKEN" ] && printf %s "$TOKEN" |
    kubectl -n mcp-tunnel create secret generic tunnel-setup \
      --from-file=setup-token=/dev/stdin
)
```

An empty entry creates nothing. Success prints `secret/tunnel-setup created`. An install with a different name substitutes it for `mcp-tunnel`, and a research preview tunnel must be on release 3.0.0 or later.